**Q: New HR partner here. The hiring review mentions "ban-the-box" and "salary-history limits", and I don't know what either check is looking for. Can you explain?**

They are two separate research items in the hiring-review skill of Anthropic's employment-legal plugin. The ban-the-box check concerns criminal records: it asks whether the jurisdiction or the locality restricts when an employer may make criminal-history inquiries, or how far those inquiries may reach. The salary-history check concerns earlier pay: it asks whether the jurisdiction restricts asking a candidate about prior salary, or relying on that salary. For salary history, Claude is told to research current rules and recent amendments. In both cases the skill calls for primary sources whose currency has been verified.